"I added the beta for status notes, so am I done?" asks the developer of a brewery's batch-troubleshooting agent, who also wants to slip in a short-lived nudge whenever the agent stops talking.

Those are two beta features on the Claude API, and Anthropic's Python example for reminding a quiet agent names both in `betas`. `thinking-display-updates-2026-08-18` covers progress updates, the `thinking` blocks that carry text under `"display": "updates"`. `mid-conversation-system-clear-at-2026-08-21` covers turn-scoped system messages, the system entries with `clear_at` that last until the next user message. The call goes through the beta client:

```python
response = client.beta.messages.create(
    model="claude-opus-5-6",
    max_tokens=16000,
    betas=[
        "thinking-display-updates-2026-08-18",
        "mid-conversation-system-clear-at-2026-08-21",
    ],
    tools=tools,
    messages=messages,
    thinking={"type": "adaptive", "display": "updates"},
)
```

The brewery developer has the first name already and adds the second for the nudge.